Coexistence is the Agent Skills evaluation dimension that asks whether adding one Skill degrades the others. It is one of five approval gates that an enterprise should set before deploying a Skill for Claude. The typical failure involves the Skill's description: a new Skill is described too broadly, so it steals triggers from existing Skills and activates on queries that those Skills were meant to handle.